To ground an agent in what the marketplace listing calls Genie's "trusted data insights," Claude needs a way to reach Databricks Genie. The route offered on the Claude marketplace uses MCP: Genie is made available over that protocol in the role of an agentic analytics tool, which takes questions in natural language. The listing that provides this is named Databricks Genie, and it is known as the Databricks Genie connector.